**Suppose someone didn't get a seat at Code with Claude 2026, or couldn't travel. Was there any way to see the talks?**

There were two ways, according to Anthropic's announcement of March 18, 2026. Anthropic said that livestream access, as well as recordings of sessions, would be available to all for Code with Claude, its developer conference. People were invited to register for the livestream. In-person attendance worked differently: space was limited in San Francisco, London and Tokyo, so a seat required an application, and attendees were to be selected by random drawing.